**Safety checks when Cowork browses**

*I figured the built-in browser has safeguards that Claude in Chrome lacks. Is that so? And does anyone see what's on screen?*

The two options carry the same safety layers. On Team and Enterprise plans where Chat and Cowork are separate options, both Cowork's built-in desktop browser and Claude in Chrome use a blocklist for high-risk sites and run safety checks on most actions. "Most" means that the checks don't cover every action.

As for the screen, those automated checks can see the latest screenshot, and Anthropic can keep a copy of that screenshot in its record of the check. This applies whichever browser option your members use.